**Spotting trends after a Claude moderation system goes live**

Once Claude is screening user-generated content in production, a team needs a way to see patterns and decide what to improve. The recommended method is to keep a record of the kinds of content being flagged. Anthropic's example moderation prompts for the Claude API already return a `categories` list naming the unsafe categories each message violated, such as Hate or Privacy, which describes the type of each flagged item. This tracking habit is the deployment practice called analyzing moderated content.